A reviewing attorney should not have to wonder whether the federal sectoral check on a Data Processing Agreement was skipped. For that reason, a review that finds no applicable overlay records "no federally-regulated data categories identified; sectoral overlay n/a". Where an overlay does apply, the provision currently in force gets researched and cited, and any sectoral gaps join the GDPR and state-privacy gaps among the deal-breakers. These are instructions to Claude from the dpa-review skill, which belongs to the privacy-legal plugin in Anthropic's claude-for-legal GitHub repository.